When a circuit board reference design was auto-generated from a chip's documentation, the attempt commonly went wrong in three ways. It could misunderstand or misuse Zener, Diode Computers' language for PCB schematics. It could misinterpret reference schematic images. It could also miss nuances in the datasheet about how circuits should be configured. Anthropic listed these failure modes on December 12, 2025, in its article "Making Claude a better electrical engineer."